A computer science student wants to make a first open-source contribution and has picked a Claude plugin that helps people build and debug Zoom integrations. He isn't sure what sort of work the maintainers would accept.

The CONTRIBUTING.md file of the Zoom plugin (`partner-built/zoom-plugin` in anthropics/knowledge-work-plugins on GitHub) lists three kinds of contribution:

1. **Reporting issues**: documentation errors or outdated information, missing use cases or scenarios, and incorrect code examples.
2. **Improving documentation**: fixing typos, clarifying explanations, adding missing code examples, and updating for new SDK versions.
3. **Adding new skills**: new use cases, new platform coverage, and new integration patterns.

A corrected typo therefore counts as a contribution, as does a report of a code example that is wrong. He can begin with either and move on to proposing a new integration pattern later.